# Compliance review notices in the Claude API

A compliance review notice is a message that Anthropic sends to an organization. Its subject is either the organization's review cases or the organization as a whole. A notice might ask for a response by a certain date, give a warning, or pose a question. In the Claude API the notice is represented by the object `BetaComplianceReviewNotice`, which belongs to the beta Compliance review endpoints.

Notices are fixed records. Once Anthropic has sent one, it doesn't change, so the notice an administrator reads on the day it arrives is the same notice a colleague reads a month later.

To read a single notice, a client calls Get Review Notice, a beta endpoint:

**GET** `/v1/compliance/review/notices/{notice_id}`

Each call reads one notice, the one named in the path. When the call succeeds with status 200, the body is a `BetaComplianceReviewNotice` object. The example response for this endpoint carries eight fields:

- `id`
- `case_ids`
- `created_at`
- `kind`
- `message`
- `organization_id`
- `respond_by`
- `type`

The endpoint's purpose is narrow: it takes one ID and returns one message from Anthropic. A person who has been told that their organization received a notice, and who holds that notice's ID, uses this call to see what Anthropic wrote.